So that managers would live through and understand being an engineer at Anthropic, Fiona Fung wanted each of them to begin as an IC, or individual contributor, and learn effectiveness on the team by shipping. Their later role was to support pods of work, the small sub-teams, and keep things agile enough for people to move where the work was. A single mission spanned Claude Code and Claude Cowork. At Code w/ Claude SF 2026, Fung placed all this under the Claude Code team's principle of staying as flat as possible.